Programmatic tool calling in the Claude Messages API has code that Claude wrote make tool calls, and that code waits about 4 minutes for each result. If the work ends in that window, send one final result when it's done. If it takes longer, still send one final result inside the window, stating that the work continues. Claude can then get the output from a later tool call, for example to a tool that reports the work's status.